**Our app calls Claude Code through the Agent SDK and we only export logs, no traces. Can we still tie its events to our request traces?**

Yes. In Agent SDK sessions and `claude -p` sessions, set `TRACEPARENT` in Claude Code's environment to your application's active W3C trace context. Each OTLP event log record that Claude Code emits then carries `trace_id` and `span_id` values joining it to your application's trace.

This works even when the traces exporter for Claude Code's beta tracing, `OTEL_TRACES_EXPORTER`, isn't configured. Your logging backend can use those two IDs to correlate the events with the rest of the trace. Interactive Claude Code sessions are the exception, since they ignore an inbound `TRACEPARENT`.